**Keeping several testers on one copy of a Claude plugin**

When a group tests a Claude plugin together, everyone should be running identical files. Zip upload on claude.ai puts the plugin on one person's own account, so a team takes a different route. The plugin folder goes into a Git repository that is set up as a marketplace, and the testers receive the repository URL. Each of them opens their plugins page in claude.ai and enters that URL through **Add > Add marketplace**, which gives the whole team the same copy to install.